# Setup review: prompts and rules for a Claude Code user on macOS

A developer asked a colleague to review their setup against what Claude Code 2.1.361 (January 6, 2027) added. They proposed one permission rule for the macOS sandbox:

```
WriteToRepository(*, visibility:public)
```

**On the rule.** "The form is right for public repositories. `WriteToRepository` governs what commands write to GitHub, GitLab, Bitbucket, Gitea and Forgejo. Decide whether you want it to ask first or to deny, since it can do either. It was added for the macOS sandbox."

**On host names.** "You typed your sandbox site list and `domain:` rules by hand. This version added a check for mistyped hosts in both. Run `claude doctor` to get a list of them, or `/doctor` to be offered fixes."

**On your second computer.** "If you want to be asked before Claude messages your sessions on other computers, that is `isolatePeerMachines`, which got a `/config` option in 2.1.361. There is also a way to stop its prompt for just the current session."

**On worktrees.** "You keep git worktrees outside `.claude/worktrees/`, so the terminal prompts you on entering one. That prompt gained a 'don't ask again' option."

**On edits in VS Code.** "You said that diff tabs get in your way. In the new look, turn off Open Diff Before Edit, and you review Claude's edits in the permission request rather than in a diff tab."